**Confirming a winner after iterating on fewer cases**

Comparing a variant's score on K selected cases with a baseline score on all cases is invalid in a Claude eval, because the two numbers describe different populations. When only the top K cases by signal are run every round, confirmation needs like-for-like numbers: one run of all cases on the baseline and one on the winning variant at the end. Those two runs use the full set, while the rounds use the trimmed set.